# Design note: rolling out guardrail input tags on the Claude apps gateway

**Goal.** Our Amazon Bedrock guardrail has a prompt attacks filter, which needs input tags on requests. The Claude apps gateway adds them when `input_tagging` is set inside the `guardrail` block of a Bedrock upstream in `gateway.yaml` and the gateway is restarted.

**Prerequisite.** Upgrade the gateway server to Claude Code v2.1.316 or later before editing the file. A version without the key exits at startup with `Unrecognized key(s) in object: 'input_tagging'`.

**Proposed setting.**

```yaml
    guardrail:
      id: gr-abc123
      version: "1"
      input_tagging: user_messages
```

This value tags text in every `user` message. Every `bedrock` upstream gets the same value, because the gateway refuses to start otherwise.

**Rejected alternative.** `all_messages_and_system` tags the system prompt too. Amazon Bedrock's guidance for the prompt attacks filter is to tag user input and exclude the system prompt, and a filter that flags Claude Code's own system prompt can block requests.

**Risks that call for a test gateway first.**

1. According to Amazon Bedrock's documentation, once a request carries input tags, every filter in the guardrail stops evaluating untagged content. The change therefore affects all of our filters, not just the prompt attacks filter.
2. Claude Code adds its own text to `user` messages, such as system reminders. We need to see that ordinary requests still go through.

**Token and cache impact.** In Anthropic's testing, a tagged session kept its prompt cache reads from one prompt to the next, and the tags added no input tokens.